**`period_to_date_spend` says "0" for a user who's been on Claude all week. Bug?**

Not necessarily. In the Spend Limits API for Claude Enterprise, `period_to_date_spend` reports a member's spend so far in the current period, for example on rows from `GET /v1/organizations/spend_limits/effective`. That spend reading can be temporarily unavailable, and when it is, the API returns `"0"` in the field instead of raising an error. A `"0"` therefore doesn't prove that the member spent nothing, so treat the value as informational. If your script divides `period_to_date_spend` by `amount` to flag members near their cap, an unavailable reading makes an active member look idle. Per-member cost reporting over a date range comes from the Usage and Cost Analytics API.